**Strip-and-retry on a 400**

Strip-and-retry is error handling that catches a 400 from the Claude API, removes the `thinking` blocks and resends. When the code does not record that it stripped them, it is a hidden edit to look for while auditing a harness for preserved thinking, the check that replayed reasoning matches its conversation on models such as Claude Mythos 5.1 and Opus 5.5+. The question for a reviewer is whether such a retry exists and whether it leaves any record of the removal.